A tool that both asks Claude for a response and lists organization members should not expect a single admin or workspace credential to do both jobs. The Messages API refuses an Admin API key and refuses a token scoped only to `org:admin`. Meanwhile, a workspace-scoped API key fails on the Admin API endpoints under `/v1/organizations/*`, with a single exception: `GET /v1/organizations/me`.